**Q: Porting our research agent to Claude Fable 5. It has a tool for spinning up helper agents, but the prompt never mentions it. Leave that alone?**

Keep the tool, and add guidance about it to the prompt. Those helpers are subagents: separate agents that the main agent hands pieces of work to, often several in parallel. Claude Fable 5 dispatches parallel subagents more readily than prior models did, so plan for the harness (the code that runs the model and its tools) to use them frequently. The prompt should also say explicitly when delegation is appropriate. For a research agent, you could state that independent lines of inquiry, such as looking into three unrelated vendors, are suitable work to hand off.